Developers who prefer not to update an existing project for Claude Opus 5.6 by hand can give the job to Claude. Those who want only a list of breakages, with no edits, can ask for that report instead. Each request goes through the `/claude-api` command.

For the report without code changes:

```text
/claude-api list what breaks moving to claude-opus-5-6. Don’t edit code.
```

For the migration itself:

```text
/claude-api migrate this project to claude-opus-5-6
```